A climbing-gym franchise has deleted the key folder from its breached link to Claude and wants to reinstall in the same container project directory. Keeping a Docker Compose `.env` is allowed when you replace a compromised MCP tunnel in Claude Enterprise, unless the old tunnel's banner said "This is a beta tunnel," which calls for a new directory.

Wait until the Owner has created the new tunnel. Before installing, open `.env` and set `TUNNEL_ID` to the new tunnel's ID and `TUNNEL_DOMAIN` to its domain.

One part of the Docker Compose setup changes. Skip the "Prepare the deployment directory" commands, and run this in your directory instead:

```bash
sudo install -d -m 0700 -o 65532 -g 65532 data
```

Continue the setup with new tokens and a new certificate authority (CA), and add the connectors again.